# Decision guide: choosing an Enterprise control for Claude Code artifacts

Claude Code can publish its work as artifacts, which are live web pages hosted on claude.ai. Four of the tools for governing them are specific to Enterprise plans, and each answers a different question.

| What you want | Tool |
| :- | :- |
| Only some groups have artifacts | **Artifacts** permission on a role |
| Old artifacts are removed automatically | Retention periods |
| A record of who did what | Compliance API Activity Feed |
| An inventory, a copy, or a single deletion | Compliance API artifact endpoints |

**Choose roles when the question is who.** With role-based access control, go to **Organization settings > Roles** in claude.ai, edit the role, and set the **Artifacts** permission. This scopes the feature to the roles you pick.

**Choose retention when the question is how long.** **Organization settings > Data and privacy** holds the period for which artifacts are kept before automatic deletion. There are two separate periods: one for artifacts still private to their author and one for artifacts that have been shared.

**Choose the Activity Feed when the question is what happened.** Querying it shows who published, shared, or deleted an artifact. To filter, look through the `activity_types` values in the Activity Feed reference and use the names containing `artifact`.

**Choose the artifact endpoints when the question is what exists.** They list the organization's artifacts, download the content of a version, and delete an artifact.

The two Compliance API tools are easy to confuse. To learn which member shared a page, query the Activity Feed, which reports events. To read that page's content or remove it, call the artifact endpoints, which act on the artifacts themselves.